A ferry operator's Java service has Claude write lengthy route guides, and its traffic passes through a network known for closing quiet connections. The developer starts designing a background heartbeat so that the line never looks unused while a long answer is pending.

The Anthropic Java SDK already does this job. It periodically pings the Claude API to keep the connection alive, which lessens the effect of networks that drop idle connections during long requests.

The pings reduce the impact, and the guidance for long work still applies. A dropped connection can make a request fail or time out with no response from Anthropic, so a large `maxTokens` value without streaming should be avoided. For the route guides, streaming (receiving the response in pieces) is the recommended approach.